**The `page` parameter of List RBAC Roles**

`page` is an optional string query parameter on `GET /v1/organizations/rbac_roles`, the List RBAC Roles endpoint in the Claude API's beta organization API (Claude Enterprise organizations only). It takes a cursor, specifically the `next_page` token from the previous response, and the request then returns the following page of roles.

```bash
curl "https://api.anthropic.com/v1/organizations/rbac_roles?page=eyJjdXJzb3IiOiAicmJhY19yb2xlXzAxIn0" \
    -H 'anthropic-version: 2026-10-21' \
    -H "Authorization: Bearer $ANTHROPIC_API_KEY"
```